Amara, a front-end developer, wants to see the HTML her MCP server hands out for its dice display. Her first idea is to paste `ui://quickstart/dice` into a browser's address bar, but a host gets the page another way.

The page belongs to an MCP App, interactive UI that an MCP server renders inside a Claude conversation. A host fetches it as an MCP resource by its `ui://` URI. Amara can do the same by POSTing a `resources/read` request to the server's MCP endpoint, with the URI in `params` and two headers:

```bash
curl -sS -X POST http://localhost:3000/mcp \
  -H 'Content-Type: application/json' \
  -H 'Accept: application/json, text/event-stream' \
  -d '{"jsonrpc":"2.0","id":4,"method":"resources/read","params":{"uri":"ui://quickstart/dice"}}'
```

The reply carries her HTML as `text`, so she can inspect what a host would load while the server is still running on her own machine.